Responses from an irrigation-planning agent for orchards keep ending mid-sentence, even though most of the job's token allowance is unspent. The agent runs Claude Opus 5.6 at `xhigh` effort with `max_tokens=8000`, and the cut-off responses show `stop_reason: "max_tokens"`.

The allowance is a task budget (`output_config.task_budget`), an advisory figure for the full agentic loop, in beta on the Messages API with a supported model and the `task-budgets-2026-03-13` header. It does not replace `max_tokens`. That parameter stays the enforced limit, a hard cap on the tokens generated in each request, and reaching it truncates the response with exactly that stop reason.

Effort controls how deeply Claude reasons about each step. At `xhigh` or `max` effort, `max_tokens` should be at least 64k so that Claude has room to think and act on each request. The developer raises `max_tokens` to 64k or more.